**Troubleshooting a deployed Claude support chatbot**

These entries apply to a customer support chatbot on the Claude API that runs behind an HTTP service, meaning an API wrapper between the web client and the chatbot code.

**The conversation loses its thread after the customer leaves and comes back.** Check whether the service has context retention, that is, whether it maintains the conversation's context across a departure and a return. Continuity in conversations depends on it.

**Text reaches the browser all at once, and the chat does not feel interactive.** Consider Server-Sent Events (SSE), a mechanism that streams responses from server to client in real time. It makes working with an LLM feel smooth and interactive.

**The service makes API calls that it does not need, and responses are slow.** Look at caching in the service. A cache can reduce unnecessary API calls and improve response times.

**Latency rose after query routing was introduced.** If a separate intent classifier now routes the customer's initial query, this is a known cost. The classifier needs an additional call to Claude, which can add latency.

**A more advanced model takes too long for a chat setting.** Some advanced models have higher base latencies, so they need longer to process a request. Before ruling such a model out, try streaming its responses. Displaying the answer progressively mitigates the impact of the longer processing time, and in some cases that is enough to make the model practical.